Appearing on both Bedrock availability lists for Claude's computer use tool is true of one Mythos version only, Claude Mythos 5.1. Amazon Bedrock pairs it with Mythos 5, and Amazon Bedrock (bedrock-runtime) pairs it with Mythos 5.2. To have all three versions for desktop control, use Microsoft Foundry (hosted on Anthropic), the Claude API, or either Claude Models on Google Cloud offering (Anthropic managed or Google managed). Microsoft Foundry (hosted on Azure) and Claude Platform on AWS list none of the Mythos models. Wherever one is listed, its status is available, not beta.